An owner who says "focus on SaaS, 10–100 employees" while HubSpot leads are being scored changes the target that company fit is measured against, but the change lasts no longer than the current session. The stated profile takes the place of the default ideal customer profile (ICP), which is any industry and 1–50 employees. Claude gets this instruction from the lead-triage skill in Anthropic's Small Business plugin, where it is called the custom ICP runtime override.